**Recalculating formulas from the command line**

To recalculate a spreadsheet's formulas in the Excel demo agent (`excel-demo/agent` in anthropics/claude-agent-sdk-demos), activate the Python virtual environment and run the xlsx skill's LibreOffice-based script on the file:

```bash
source .venv/bin/activate
python .claude/skills/xlsx/recalc.py Budget_Tracker.csv 30
```

Here `Budget_Tracker.csv` fills the `<excel_file>` position, and `30` is the timeout in seconds, which may be left out. The general form is `python .claude/skills/xlsx/recalc.py <excel_file> [timeout_seconds]`, and the script doing the work is `recalc.py`.